**Q: Our hosts export `AWS_REGION` for other services and I can't touch it. How do I make the Claude client use a different region?**

Give the region to the Claude Platform on AWS client when you create it, and that value overrides `AWS_REGION`. The Python form is:

```python
from anthropic import AnthropicAWS

client = AnthropicAWS(aws_region="us-west-2")
```

TypeScript and PHP call the option `awsRegion`, and Go calls it `AWSRegion`. Java and Rust both use the `.region()` method, while C# sets `AwsClientOptions.AwsRegion`.

The client, which is in beta, uses the region to sign requests with SigV4 and to build the base URL. It has no default region, so it fails with an error if it needs one and can't find it. The Python call above still reads the workspace ID from `ANTHROPIC_AWS_WORKSPACE_ID`.